**Q: So I have an application form that needs a bunch of fields completed and then my signature at the end. Which commands in the PDF Viewer plugin should I use together for that?**

Use `/pdf-viewer:fill-form` along with `/pdf-viewer:sign`. The tips in the `/pdf-viewer:sign` command suggest pairing it with `/pdf-viewer:fill-form` for complete form workflows. The two cover different parts of your job: `/pdf-viewer:fill-form` fills PDF form fields interactively, and `/pdf-viewer:sign` places a signature or initials image on the page. Both commands belong to the PDF Viewer plugin in Anthropic's GitHub repository anthropics/knowledge-work-plugins. The signature added this way is only an image, not a certified or cryptographic digital signature.